Keeping an API key out of TypeScript source code takes no extra configuration with Anthropic's SDK. A developer sets `ANTHROPIC_API_KEY` or `ANTHROPIC_AUTH_TOKEN`, or has an `ant auth login` profile, and then constructs the client as `new Anthropic()`, which resolves credentials from those places. That is the preferred setup for local development. Only when a particular key must be injected does the constructor receive one explicitly:

```typescript
import Anthropic from "@anthropic-ai/sdk";

const client = new Anthropic({ apiKey: "your-api-key" });
```